**Keys in a Claude Approvals classifier's `def.yml`**

The `def.yml` file defines a custom classifier for Claude Approvals (public beta, Team and Enterprise plans), and each of its keys does one job:

- `version` is the format's version, `1`.
- `description` is one line that says what the classifier asks.
- `model` is the Claude model that answers, such as `opus` for an Opus model.
- `prompt` is the question.
- `outputs` holds the answers that the model picks from.

Three further keys are available to a definition: `inputs`, `tools`, and `budget`.